"Using Haiku as a sub-agent", a Claude Cookbook recipe published March 13, 2024, shows what a Claude Haiku 5.5 sub-agent returns after reading one of Apple's quarterly earnings PDFs. The sample extraction is a Markdown report divided into numbered sections, among them:

1. Document Identification
2. Total Net Sales for the Quarter
3. Net Sales by Category
4. Net Sales by Reportable Segment
5. Key Contributors to Changes in Net Sales

A sub-agent here is a model call that pulls the relevant information out of an earnings release.